**Q: We shelved our multi-agent setup on Claude Opus 4.8 because the lead agent wasn't dependable enough with its workers. Worth revisiting on Claude Fable 5?**

It is worth another test, because delegation and collaboration improved. A subagent is a worker agent that a lead agent hands part of a task to. Compared with Claude Opus 4.8, Claude Fable 5 is significantly more dependable at dispatching subagents in parallel and at sustaining them once they are running.

Communication improved too. Claude Fable 5 reliably manages ongoing exchanges with long-running subagents, and it does the same with peer agents that work alongside it. Together these cover starting the workers, keeping them going, and staying in contact over a long job.